Reading the Compliance API's Activity Feed from a standalone Claude Console organization on the Claude API takes two steps in order. First, an organization admin opens the Compliance page (`platform.claude.com/data-controls/compliance`) and switches on the toggle labeled **Compliance API**; there is no waiting period. Second, a new Admin API key is created, and that key is what reaches the feed.